**Q: After the model scrolls a page in the browser-use-demo, it gets a picture of what's now on screen, right?**

Right, since 10/14/25. On that date the `_scroll` and `_scroll_to` methods in `browser_use_demo/tools/browser.py`, in the anthropics/claude-quickstarts repository, were enhanced to return a screenshot after the scrolling action. A stabilization delay of 0.5s was added before the screenshot is taken, so that the image shows the new viewport content. The purpose is to give the model visual feedback after a scroll. The demo's changelog notes that this makes scrolling consistent with the behavior of the navigate action.